Ending a member's sign-ins without removing the member became possible for Claude Enterprise (claude.ai) organizations on November 5, 2026. After the request, the member was signed out of Claude everywhere, still belonged to the organization, and could return by signing in. Some things were not ended by the request. The capability shipped in beta, with a beta header, as part of the Admin API.